**Pausing outside access without wiping the guest list**

An owner of a Claude Enterprise organization wants to suspend outside partners' access to staff-made artifacts during a reorganization. He worries that everyone will have to be invited again afterward.

Turning off email invitations (a beta feature) in Organization settings > Artifacts acts as a pause. Invited people can't open the artifacts until the setting is turned back on, but accepted invitations aren't deleted. Pending invitations keep their clock and still expire 30 days after they were sent.

One group is excepted. Colleagues invited at a domain the company has verified keep access as long as two conditions hold: they're signed in to another organization under the same parent organization, and the Enterprise setting "Email invitations within your parent organization" is on. If he leaves that setting on, those colleagues can go on opening the artifacts.